Claude Code on the web, at claude.ai/code, can show Model Context Protocol (MCP) elicitation forms, which a remote MCP server sends during a tool call to collect input from the person. It applies its own form rules on specification version 2026-07-28. The server should stick to the field types, string formats, and schema keywords that the specification permits, put no more than 64 fields in a form, and offer no more than 256 options in a single choice. A form that breaks any one of these rules can be refused by Claude Code on the web.